**A label alone does not protect a settlement communication**

Putting a settlement marker on a demand letter is not enough to secure protection, because that protection arises from conduct and context. The letter's substance, and not only its label, has to be structured to support the chosen posture, and the forum's rule (FRE 408 federally, a state equivalent otherwise) has to be researched. This is the view set out in the fourth item of the pre-draft gate, the checklist run before drafting by the `demand-draft` skill in Anthropic's litigation-legal plugin, from the claude-for-legal repository.